**`MCPServer` in version 2 of the MCP Python SDK**

`MCPServer` creates an MCP server in version 2 of the MCP Python SDK, the official Python library for MCP. It is imported from `mcp.server`. A minimal `server.py` for a server named "rooms" looks like this:

```python
from mcp.server import MCPServer

mcp = MCPServer("rooms")

# your tools go here

if __name__ == "__main__":
    mcp.run()
```

The assignment to `mcp` creates the server, and `mcp.run()` starts it. Tools for Claude are written between those two parts, using the `mcp` variable.